**Worked Example: Creating 350 Zoom Meetings in One Day**

A team needs a backend job that creates 350 meetings through the Zoom REST API in a single day. The plan below applies the guidance in `build-zoom-rest-api-app`, a skill of the Zoom plugin for Claude.

*Step 1: choose the app type.* The JWT app type on the Zoom Marketplace is deprecated, so the team picks Server-to-Server (S2S) OAuth, as the skill directs. The deprecation applies to the app type only and does not extend to JWT token signatures.

*Step 2: apply the matching `me` rule.* The `me` keyword depends on app type. An S2S OAuth app must not use it, so the job leaves it out. Had the team built a User OAuth app, `me` would be mandatory, and passing a userId could produce an "Invalid token" error.

*Step 3: count the hosts.* Zoom enforces a hard limit of 100 meeting creates or updates per user per day, which the skill treats as unrelated to rate limits. Slowing the requests down does not lift it. The skill's advice for bulk work is to spread it over host users. For 350 creates, three hosts cover only 300, so at least four are needed, and any same-day updates count toward the cap as well.

*Step 4: handle errors.* On "401 Unauthorized", the job's owners check for an expired token or wrong scopes. On "429 Too Many Requests", the job reads the reset time from the response headers.